**Q: My MCP client strips `_meta` from tool blocks before carrying them into the next sampling request, since it's optional anyway. Any downside?**

Yes, you may give up caching optimizations. In the Model Context Protocol (MCP) 2026-07-28 schema, both `ToolUseContent` (the assistant's request to call a tool) and `ToolResultContent` (the result provided back to the assistant) have an optional `_meta` field of type `MetaObject`, holding metadata about the tool use or tool result. Clients SHOULD preserve this field when including tool uses and tool results in subsequent sampling requests, because keeping it enables caching optimizations. So when `_meta` is present on either block, carry it forward instead of dropping it. Both types are deprecated as of protocol version 2026-07-28 (SEP-2577) and remain in the specification for at least twelve months.